A 3-8% conversion rate is the expected range for a re-engagement email sequence, while a win-back sequence is expected to convert at 1-3%. Opens run 15-25% for re-engagement and 15-20% for win-back, click-through runs 2-5% and 2-4%, and unsubscribes run 1-2% and 1-3% respectively. These numbers come from the benchmark table in the email-sequence skill, which ships in Anthropic's Marketing plugin and calls for tailoring them to industry and audience when those are known.